An inventory script for a tax-form explainer is supposed to list every Claude agent the company owns. Its author signs in once through the browser, runs the listing with Anthropic's `ant` CLI, and gets a shorter list than the team's spreadsheet, which spans three workspaces.

The short list is expected. A token from an interactive `ant auth login` is bound to one organization and at most one workspace, and the Claude API shows only the resources that belong to that workspace. One sign-in therefore cannot list agents from all three.

To see which workspace the list came from, run `ant auth status`. To cover the others, create a named profile (a saved login) for each workspace and repeat the listing under each one with `--profile <name>`:

```sh
ant auth login --profile tax-eu
ant auth login --profile tax-us
```